`ended while the background service was off` is a status that Claude Code v2.1.248 added to agent view, the research-preview list of background sessions opened with `claude agents`. It marked as stopped a session that wasn't waiting on user input and was found dead more than 48 hours after its last activity, such as after the machine was off for days. Pressing `Enter` on that row asked before resuming the saved conversation. Previously the session reappeared as a fresh failure at the top of the list, and one `Enter` brought the old conversation into the foreground.